**Any API key should work for the per-user analytics endpoint, right? I was going to reuse whatever key we already have.**

Not any key. List User Activity (`GET /v1/organizations/analytics/users`), in the Claude API's beta organization analytics API, has two requirements. First, your organization has to be on a Claude Enterprise plan, which is the plan the endpoint is available to. Second, the API key making the call needs the `read:analytics` scope, a permission attached to the key. Check the existing key for that scope before you reuse it. With an Enterprise organization and a key carrying `read:analytics`, you can request per-user activity metrics for a chosen day.